Priya maintained a Python script that ran a code-review agent, and her team asked her to rewrite it in TypeScript. She copied over the two environment variables the script passed to the agent and assumed the rest of her shell's variables would come along as before.

They do not. In the Claude Agent SDK, the `env` option sets environment variables for the Claude Code process that runs the session, and the two languages treat it differently. The Python SDK merges the supplied values over the inherited environment, so everything else survives and the supplied values win when names collide. The TypeScript SDK replaces the subprocess environment with whatever `env` contains, so Priya must spread `process.env` into it to keep the rest. If she leaves `env` unset, the subprocess inherits her environment in both languages.